**Five mistaken assumptions about memory in Claude Managed Agents**

A memory store is a collection of text documents, called memories, that an agent can use across sessions. The feature is in beta.

*"The agent picks up where the last session stopped."* It doesn't by default. Every Managed Agents session opens with a fresh context, and the state built up during a session is lost when it ends. Preferences, conventions, domain knowledge and lessons from earlier mistakes survive when they live in an attached memory store.

*"The agent needs a special memory tool."* In the usual setup, the store appears as a directory in the session's sandbox, and the agent works on it with its ordinary file tools. What it does need is the agent toolset, enabled at agent creation. Two setups differ: self-hosted sandboxes hold a synced copy instead of a live mount, and Amazon Bedrock supplies memory tools that the service runs instead of a directory.

*"An overwritten memory is lost."* Each change produces a memory version that can't be altered afterward. Versions form an audit trail of everything the agent writes and allow recovery to a point in time.

*"One big notes file is the simplest design."* A single memory can't exceed 100 kB, about 25k tokens, and a store has room for up to 10,000 memories. Many small files with one focus each are the recommended structure.

*"Memory stores work under zero data retention."* They aren't eligible for ZDR. The only exception is self-hosted Managed Agents under Legacy ZDR. Sessions are stateful resources, and their transcripts remain until you delete them.